**Why Claude's earlier reasoning cannot be edited before it is sent back**

Altered reasoning text could cause safety issues, so Claude's extended thinking on Amazon Bedrock includes a way to detect tampering. An application may carry the model's earlier reasoning into a follow-up conversation, but it has to leave the thinking text unchanged, because the content is verified cryptographically. The mechanism is the `signature` field. In the assistant message it appears within `reasoningText`, alongside the `text` field that contains the thinking, and it confirms that the returned reasoning is what Claude originally produced.